Where should a bike-rental fleet manager go to put Claude usage on the shop's own account? The product owner of a repair-diagnosis app first suggests the marketing home page, with artwork still to be commissioned. Claude Platform already supplies the control. Linked billing, part of the Claude Platform OAuth beta, starts with the "Link your Claude organization" button, and its HTML, colors and logo are ready to copy. It belongs where customers manage billing or integrations in the product, so the app's billing or integrations screen is the place for it. The button only begins the approval. When the manager clicks it, the browser sends the click to the app's back end, which sends a pushed authorization request to `auth.claude.com` and redirects the browser to the approval page. There the manager selects the Claude organization that will pay.